**Q: My wrapper for updating Claude Tag Bundle credentials only handles 400s, since I assumed every endpoint-specific failure is a bad request. Is that enough?**

It isn't. The Claude API's beta Update Bundle Credential endpoint also reports specific codes with statuses 403 and 409, each in `error.details.error_code`.

The HTTP 403 codes are:

- `api_key_scope_missing`
- `claude_tag_writes_not_enabled`
- `compliance_configuration_restricted`
- `organization_level_scoped_api_key_required`
- `remote_sessions_not_enabled`

The HTTP 409 codes are:

- `credential_already_exists`
- `credential_host_in_use`
- `slack_channel_set_up_settings_conflict`

Add branches for these eight codes alongside your 400 handling. The general HTTP errors of the Claude API can come back from this endpoint as well.